The team behind a language-tutoring app wants to build a permanent dashboard that shows tamper-checked Access Transparency events from Claude Platform. Before writing parsers, the lead asks whether the underlying API is stable and whether the company can get it at all.

The feature they need is the Access Transparency transparency log, an append-only, signed record of those events served by the Compliance API. Two conditions shape the plan. First, the log is in beta, which means its endpoints and response shapes may change during the beta period, so the dashboard's parsing code should be easy to revise. Second, the log is part of Access Transparency, which is offered to eligible customers. Once Access Transparency is enabled for the organization, Anthropic maintains the log for it. The team's first step is therefore confirming eligibility and enablement of Access Transparency itself.